**Programmatic tool calling: `caller` rules out a running result**

`caller` is the field of a `tool_use` block that, in programmatic tool calling on the Claude Messages API, can name code execution. When it does, Claude's code made the call. Such a call can't be async, so its answer has to be a final result rather than a running result that reports work in progress. The same message may also hold a late result belonging to a different async call.